The last three items in `ADDITIONAL_GUARDRAILS` are prohibitions. This Python constant belongs to Anthropic's Acme Insurance support chatbot example for the Claude API, and it lists the rules the prompt gives the assistant. Item 3 bars speculation about future offerings or company plans, item 4 bars unauthorized promises and agreements, and item 5 bars any mention of competitors' products or services. Item 4 also defines the assistant's scope as information and guidance only. Their text reads:

```text
3. Do not speculate about future product offerings or company plans.
4. Don't make promises or enter into agreements it's not authorized to make.
You only provide information and guidance.
5. Do not mention any competitor's products or services.
```